**Before I build our cost controls around session budgets in Claude Managed Agents, what restrictions should I design for?**

Three of them shape the design. First, the cap is list-priced: `max_list_cost` is compared with the session's cost at list prices. Second, USD is the only accepted `currency`. Third, a budget is create-only, meaning that a session acquires one solely through the `POST /v1/sessions` request that creates it. Your code therefore has to decide on a limit up front and cannot attach one to a session that started without it.

```json
"budget": {
  "type": "limit",
  "max_list_cost": { "amount": "2500", "currency": "USD" }
}
```

The `amount` is in cents, so this caps spend at $25.00. A budget set at creation can be changed afterwards. All of this is under the `managed-agents-2026-04-01` beta.